Three staff addresses at a veterinary appointment-booking service are supposed to receive agent alerts. To test them, the developer mailed each one from her laptop through the same relay, but those messages never came from the server that will send the alerts.

Self-hosted Claude Managed Agents has its own test. The `cma-server` binary includes a `check-mail` subcommand that takes `-config /etc/cma-server/config.yaml` and `-to <address>`, sends a test email, and says whether the SMTP server accepted it. After setting up email, she runs it once per recipient, so three times in total. On Docker Compose the call looks like this, with `linux_arm64` in place of `linux_amd64` on an Arm host:

```bash
docker compose exec cma-server /opt/cma-server/bin/linux_amd64/cma-server check-mail \
  -config /etc/cma-server/config.yaml -to user@example.com
```

Each run replaces `user@example.com` with one of the three addresses.